**Locating the block that the Claude API wouldn't accept**

Long message histories make it hard to spot which content triggered a 400. When the cause is a `fallback` block left by server-side fallback (beta), the error gives the position itself: the text `Input tag 'fallback' found using 'type' does not match any of the expected tags` comes after a path of the form `messages.{i}.content.{j}`. What's missing is on the request, though. Add the `server-side-fallback` beta, such as `server-side-fallback-2026-07-01`, to this call and to every other call in the conversation.